The `stop_reason` field comes with every successful Claude Messages API response, and handling code should read it every time. Its values call for different actions. `max_tokens` means the output hit your limit, `pause_turn` means a server-tool loop reached its iteration limit and needs continuing, `tool_use` means Claude is calling a tool and awaits the result, and `refusal` means Claude declined. Requests that enable Resumable Messages (beta) follow separate steps for these four values.